**Two things I want from the Messages API: control over what happens to outdated thinking blocks, and a report of which ones were affected. Are those separate opt-ins?**

One beta header covers both: `thinking-binding-controls-2026-08-01`. The mechanism behind your question is the prefix check, which Claude models with preserved thinking, such as Claude Opus 5.6 and Claude Sonnet 5.5, run on thinking blocks that you send back. A block fails when `system`, `tools`, or an earlier message changed after Claude produced it.

On the request side, the header makes the setting `thinking.block_binding.prefix_mismatch_behavior` available, which picks the outcome of a failure. On the response side, it adds an array named `input_transformations`. In the Python SDK, pass `betas=["thinking-binding-controls-2026-08-01"]` to `client.beta.messages.create(...)`.